**The tolerant parser in the Python SDK**

The tolerant parser is the part of Anthropic's Python SDK that turns streamed tool-input JSON into an object. Given malformed JSON, it can hand back a truncated object with no error. This matters once a Claude API tool has `eager_input_streaming` enabled, since the server has then stopped validating the input. The application checks the parsed value before the tool runs.

```python
def is_valid(tool_input):
    return (
        isinstance(tool_input.get("path"), str)
        and isinstance(tool_input.get("contents"), str)
    )
```